The post-update review for Claude Fable 5.2 lists what to examine after the model ID has changed from `claude-fable-5-1` to `claude-fable-5-2`. Its five items, in order:

1. Check whether your code edits history.
2. Check model switches.
3. Move computer use to the toolset, `computer_toolset_20260801`.
4. Update the advisor, if you use the advisor tool.
5. Rerun your evals.

The first four items line up with the four changes from Claude Fable 5.1 that can break code.